A records clerk keeps a tally on a sticky note, one mark per message sent to Claude, hoping to work out how many she gets. The numbers never line up: twenty quick questions barely moved her usage on Tuesday, and a handful of requests in one long thread moved it a lot on Wednesday.

The tally fails because Claude for Government does not count usage in messages. Each message consumes an amount of her allowance proportional to how much work it takes to answer. A short question in a new conversation uses very little. A long conversation uses more, and so does a request that produces a lot of output. To see where she actually stands, she can sign in to the web portal and open the **Usage** tab.